**Q: Which tool names should I expect Claude to call for Softr data work?**

The Softr connector, which gives Claude access to your Softr workspace, includes these database and record tools:

- Creation: `create_database`, `create_table`, `create_field`, `create_record` and `create_records`
- Aggregation: `aggregate_data`
- Deletion: `delete_database`, `delete_table`, `delete_field`, `delete_record` and `delete_records`

Each of the five creation tools has a deletion tool with a matching name, and the record tools come in singular and plural forms. Since the set includes deletion tools, note that every action runs with your own permissions and that you choose read-only, edit, or full access per workspace when connecting.